Model architecture, data collection, loss functions and optimizer selection all feed into the embedding process, which turns text into vectors for comparing meaning. The models involved are powerful neural networks, similar to generative models in that they capture and compress semantic context. Having experienced researchers optimize every part of that process, these four included, is the explanation given for the embedding quality of Voyage AI, an embeddings provider by MongoDB that Claude developers can use.